Bucket limits on `/v1/organizations/usage_report/messages`, the usage endpoint of Claude Platform's legacy Usage and Cost API, vary with the granularity chosen through `bucket_width`. A bucket is a fixed time interval of aggregated usage. Each granularity has its own default and maximum number of buckets:

| Granularity | Default limit | Maximum limit |
| --- | --- | --- |
| `1m` | 60 buckets | 1,440 buckets |
| `1h` | 24 buckets | 168 buckets |
| `1d` | 7 buckets | 31 buckets |